# Questions and Answers: Writing UI State from a Listener

These answers cover the UI State and Components Specification of the email-agent demo in `anthropics/claude-agent-sdk-demos`, a TypeScript project. UI state there means persistent, typed data identified by a state ID such as `financial_dashboard`.

**Can a listener write UI state, or only an action?**
Both can. The proposal gives `ListenerContext` a `uiState` object with the operations that actions get from `ActionContext`.

**What does a listener file need to export?**
Two things: a `config` typed as `ListenerConfig`, and an async function `handler(email: Email, context: ListenerContext): Promise<ListenerResult>`. The sample file, `agent/custom_scripts/listeners/finance-email-tracker.ts`, imports those four types from `'../types'`.

**How do I change a single field of the state?**
The `uiState` interface lists two methods, `get` and `set`, and `set` takes the complete object. Load the state, alter it in memory, and store all of it again.

```typescript
import { ListenerContext, ListenerResult, Email } from '../types';
import { FinancialDashboardState } from '../ui-states/financial-dashboard';

export async function handler(
  email: Email,
  context: ListenerContext
): Promise<ListenerResult> {
  const stateId = 'financial_dashboard';
  let state = await context.uiState.get<FinancialDashboardState>(stateId);
  if (!state) {
    state = { expenses: [], income: [], categories: {}, monthlyTotals: {} };
  }
  // modify state here
  await context.uiState.set(stateId, state);
  return { executed: true, reason: 'State saved' };
}
```

**Why is the null check there?**
The signature is `get<T>(stateId: string): Promise<T | null>`, and null means that no state exists under that ID yet. The fallback supplies empty `expenses` and `income` arrays with empty `categories` and `monthlyTotals` objects.

**Does `set` return the saved state?**
No. Its return type is `Promise<void>`, so keep using your local `state` variable after the call.